**Q: What post-deploy check should follow a plugin version upload in Python? The plugin is unpinned, so I figured none.**

Keep a check. In the Claude Enterprise Plugins API, an upload to an unpinned plugin is normally served once stored, but on rare occasions it is stored without being served. That can happen while a version saved in claude.ai is waiting for its content scan. Fetch the plugin and compare its `served_version_id` with your version's `id`:

```python
# version is the object returned by versions.create
plugin = client.organization.plugins.retrieve("plugin_01Hq3vX8kZcN2mB7pR4tY9wL")
is_served = plugin.served_version_id == version.id
```

If they differ, you can set `served_version_id` to your version. Doing so also pins the plugin: later uploads stop being served automatically, and the pin cannot be removed through the API or in claude.ai.